**Q: New to the Claude API here. My config says `claude-sonnet-5`, and a colleague keeps mentioning "aliases" and "pinned snapshots." What should I read to understand how these names work?**

Read the Claude Platform page titled "Model IDs and versioning." It explains all three concepts that you've run into, namely model IDs, aliases, and pinned snapshots:

https://platform.claude.com/docs/en/about-claude/models/model-ids-and-versions

The string in your config is a model ID, the identifier for Claude Sonnet 5 on the Claude API. IDs can differ by platform. On Amazon Bedrock the same model is `anthropic.claude-sonnet-5`, and on Amazon Bedrock (bedrock-runtime) it is `global.anthropic.claude-sonnet-5`. For the rules on aliases and pinned snapshots, go to that versioning page.